**Q: Before writing my own stopwatch wrapper: is there something ready-made for checking how long one kind of Claude API call takes?**

There is. The claude-api skill includes a probe script, `shared/latency-optimization/latency_probe.py`, which belongs to its `latency-optimize` workflow. The probe times one request shape (a single kind of call) and takes that measurement without your application running.

Its scope is that one shape. For an agent, the wait that matters is the whole task, including every call in the loop and the tool execution between calls. The workflow's ground rules still apply: nothing billed runs without your yes, the current setup is timed beside the change in the same run, and timings taken without an eval are labeled "quality not checked".